**Decision guide: missing or conflicting data in the estate-and-tax-brief skill**

The estate-and-tax-brief skill in Anthropic's Claude for Financial Advisors plugin compares a household's estate plan with what its accounts show. It separates gaps that hold up the brief from gaps that the brief reports.

**Is the household's identity unconfirmed?** Hold the file and ask the advisor at once.

**Is an overlapping data read waiting on a book-of-record question,** meaning which system counts as authoritative? Hold the file and ask as soon as the question arises.

**Do two systems contradict each other about an account's present-day titling or beneficiary?** This also blocks the file and is raised immediately.

**Was a source simply unreachable?** Write the markdown brief anyway. The affected section carries a placeholder sentence and a pending marker, the Executive Summary says that the source never answered, and questions about the gap go in chat once the file exists.

**Did the plan fail to supply an intended owner or beneficiary?** The cell in the comparison table reads "— pending estate documents".

**Did no system return the actual titling or beneficiary?** The cell reads "— pending [system]".

**Is either side of a row pending?** The Match? column reads "can't compare — [the side that's missing]". It never says "Yes" or "No" on such a row, and no unknown cell is left blank or filled with a guess.

**Does the gap prevent a comparison for an account or trust in the flags list?** State that explicitly rather than leaving the item out. Flags that can be assessed are ordered within their tier by dollar size and consequence; in the skill's illustration, a $5M unfunded trust appears ahead of a $50k titling gap although both are "High" by category.